A dashboard builder is plotting daily Claude token use, and his chart code crashes on a holiday when nobody worked. His data comes from the Claude API's legacy report `GET /v1/organizations/analytics/usage_report`, open to Claude Enterprise organizations with a `read:analytics` API key.

Each entry in the response's `data` array is a time bucket with three fields: `starting_at` (inclusive), `ending_at` (exclusive) and `results`, an array of usage rows. There is one bucket per `bucket_width` interval, including intervals with no data, and those have an empty `results` list. His code assumed that a first row always exists, so it needs to handle the empty array. When a bucket has data, `results` holds a single combined row if `group_by[]` is omitted, or one row per group, up to the top 100 groups. New integrations should use `GET /v1/organizations/analytics/usage`.